# Decision guide: registrants, attendees and session access in the Zoom Events API

Several Zoom Events API operations deal with who signs up for, reserves or attends an event. This guide follows the inventory in `skills/rest-api/references/events.md`, part of the partner-built Zoom plugin for Claude in anthropics/knowledge-work-plugins. The base URL is `https://api.zoom.us/v2`.

**Do you need the people registered for an event?** The Registrants tag lists them with `GET /zoom_events/events/{eventId}/registrants` (`getRegistrants`). If you want the event registrations report instead, call `GET /zoom_events/events/{eventId}/reports/ticket_registration`.

**Do you need the attendees of one session?** The other Registrants operation, `getSessionAttendeeList`, lists them at `GET /zoom_events/events/{eventId}/sessions/{sessionId}/attendees`. The matching report has a different path, with `reports` before `sessions`: `GET /zoom_events/events/{eventId}/reports/sessions/{sessionId}/attendance`.

**Is the question about attendance at the event level?** Use `GET /zoom_events/events/{eventId}/reports/event_attendance`, which returns the event attendance (Live or Lobby) report.

**Are you handling reservations for a session?** Everything goes through `/zoom_events/events/{eventId}/sessions/{sessionId}/reservations`, and the method decides the action. Choose GET for `ListSessionReservations`, POST for `AddSessionReservations`, or DELETE for `DeleteSessionReservations`.

**Do you need a token for joining a session?** The operation `getSessionJoinToken` gets a ticket session join token, identified by Event ID and Session ID:

```
GET /zoom_events/events/{eventId}/sessions/{sessionId}/join_token
```

Whichever operation you pick, confirm its scopes on the Zoom API Hub operation page, because they are defined per operation.